**Q: Every user has to press Connect for each of our remote connectors in Claude Desktop. Any way to skip that?**

Claude Desktop v20.10192.0 (2026-12-29) added two ways for third-party (3P) deployments. Both applied to remote connectors that you define in `managedMcpServers`, and both signed users in without a Connect press:

- `oauth.autoConnect` signed users in by their Windows sign-in.
- `oauth.enterpriseManaged` signed users in by your organization's identity provider, such as Okta.

An incomplete entry had a visible cost. If the connector's entry lacked a setting that these options needed, the connector wasn't loaded. When a connector disappears after you add either option, check that entry for a missing setting.